**Fields of a CreateEnvironment call**

CreateEnvironment (`client.beta.environments.create` in the Python and TypeScript SDKs) makes the environment that a Claude Managed Agents session later references by `environment_id`. Managed Agents is in beta. The body has a required `name` string, an optional `description`, a key-value `metadata` object and a `config` object. Inside `config`, `type` is `cloud` or `self_hosted`, `networking.type` is `unrestricted` or `limited`, and `packages` is an object. `networking` is a union type, detailed in the SDK types.

```json
{
  "name": "build-env",
  "config": {
    "type": "cloud",
    "networking": { "type": "unrestricted" },
    "packages": { }
  }
}
```